Ravi manages a platform team that followed Anthropic's published advice for running Claude Code on a large codebase. The team layered its CLAUDE.md context files and named an owner, yet a few problems tied to its in-house build tooling remained. He wanted to know whether the team had missed a step and who could help.

Anthropic's May 14, 2026 article "How Claude Code works in large codebases" anticipates this gap. Anthropic says the patterns it describes have worked across many of its customers, and that the guidance assumes a conventional setup. Any remaining complexity requires judgment specific to the codebase, the tooling and the organization.

For that remaining part, Anthropic points to its Applied AI team. That team works directly with engineering teams to translate the general patterns into an organization's specific requirements, which is the kind of help Ravi's leftover problems call for.